Getting a feel for how Claude reads your code is the reason to begin with only a small part of a repository. An answer that falls short calls for a follow-up question or a request for clarification. Whatever Claude finds should be reviewed by a person and treated as the opening for more investigation and discussion with the team. Anthropic recommends these practices for anyone connecting a codebase through Claude's GitHub integration.